To stop repeating the same guidance in Claude Code conversation after conversation, write it down once and let it be picked up automatically. The steps are short: make a directory, put a file named `SKILL.md` in it, and place the directory in `~/.claude/skills/` (personal) or `.claude/skills/` (project). Discovery and use then happen on their own, without an API upload. What you have built is a custom Agent Skill.